"What do I tell Claude when I abandon a job?" asks a developer whose subtitling service translates a season of episodes. Job 31 was stopped after two more episodes finished, and Claude hasn't heard about them.

The job is an async tool call on the Claude Messages API, meaning it was first answered with `status: "running"` and its outcome was due later. To end it early, the developer writes a `failed` `tool_result` whose `content` has three parts in order: what identifies the work, such as the job ID; any output not yet sent; and a fixed closing text.

```json
{
  "type": "tool_result",
  "tool_use_id": "toolu_01",
  "content": "Job 31: episodes 4 and 5 translated. This tool call was stopped before it finished. Its outcome is unknown.",
  "status": "failed"
}
```

The result only informs Claude, so the service still has to halt the translation work in its own code.